A sprint dashboard agent only needs to look at issues. Its developer connected a GitHub server and then wrote a prompt paragraph asking the agent to leave every other tool alone.

Claude Managed Agents (beta) offers a configuration setting for this. By default, all tools exposed by a Model Context Protocol (MCP) server are enabled. To allow only specific ones, set `default_config.enabled` to `false` in the server's `mcp_toolset` entry and explicitly enable the wanted tools in `configs`:

```json
{
  "type": "mcp_toolset",
  "mcp_server_name": "github",
  "default_config": { "enabled": false },
  "configs": [
    { "name": "get_issue", "enabled": true },
    { "name": "list_issues", "enabled": true }
  ]
}
```

This entry goes in the agent's `tools` array, and `github` must match a server declared in `mcp_servers`. With it, `get_issue` and `list_issues` are on and the server's other tools are off.